Members of a birdwatching log currently enter through a password form or a couple of third-party login buttons. Several have asked to use the Claude account they already have. The fitting piece is the Claude sign-in button from Claude Platform OAuth. It goes next to the other sign-in options, and its `href` points to the route on the app's back end that starts the sign-in, which is `/auth/claude` in Anthropic's sample.

```html
<a class="claude-button" href="/auth/claude">
  <!-- inline Claude logo <svg> from Anthropic's sample -->
  Sign in with Claude
</a>
```

The developer adds the Claude button CSS as well, because the sample depends on it. Claude Platform OAuth is prerelease Beta Service software that might not suit production use, and its endpoints, parameters and behavior can change during the beta.